The team behind a legal-drafting tool wants a chat alert whenever Anthropic limits one of its law-firm customers or lifts a limit. Their engineer went looking for an event to subscribe to. Each firm has a Claude Platform user profile, and the changes in question are enforcement actions, meaning restrictions or bans that Anthropic places on a profile.

No such event exists: Anthropic doesn't send webhook events when an action opens or ends. Polling is the way to detect these changes. The engineer lists user profiles at regular intervals with `enforcement_status[]=restricted` and `enforcement_status[]=banned`, saves the result, and compares each profile's `enforcement_status` and `enforcement_actions` with the values from the previous run.

One case needs careful wording in the alert. When a profile disappears from the filtered list, it either shows no open action or was deleted, so the disappearance has two possible meanings.